Amazon Bedrock and Claude Models on Google Cloud (Google managed) share a limit for the Enterprise Frontier Safeguards (EFS) beta. When a company has a Business Associate Agreement (BAA) with Anthropic, EFS is not currently available to it on either of these two platforms. The limit is tied to having the BAA.